The Slack MCP in Claude Enterprise is a connection between Slack and Claude. It lets employees pull Slack context into Claude and act on that context directly. Anthropic's Salesforce case study, originally published Oct 26 2026, describes it among the uses of Claude beyond engineering, along with Slackbot and Claude Tag.